The `"explanation"` key is marked optional in both example prompts for content moderation with the Claude API, and each prompt attaches its own condition. In the Python function `moderate_message`, which returns a binary verdict, it belongs in the JSON only if there is a violation. In `assess_risk_level`, which returns a grade from 0 to 3, it belongs only if the risk level exceeds 0. Dropping the key from the response altogether cuts output tokens even further.

```text
"explanation": [Optional. Only include if there is a violation.]
"explanation": <Optional. Only include if risk level is greater than 0>
```